**Keeping details alive across tool result clearing with the memory tool**

Context editing, a beta feature of the Claude API enabled with the `context-management-2025-06-27` header, can remove old tool results from a conversation through its `clear_tool_uses_20250919` strategy. Removal becomes a problem when a workflow is long enough to outgrow the context window and Claude still depends on something an early tool call returned. The memory tool addresses this: Claude copies the details it needs into memory files, and once the original results are gone, it reads them back from there. An agent working through edits to a large number of files might, for instance, maintain a running summary of the changes already finished.

Both features are switched on in a single request. In the Python SDK:

```python
client = anthropic.Anthropic()

response = client.beta.messages.create(
    model="claude-opus-5-6",
    max_tokens=4096,
    messages=[{"role": "user", "content": "Hello"}],
    tools=[{"type": "memory_20250818", "name": "memory"}],
    betas=["context-management-2025-06-27"],
    context_management={"edits": [{"type": "clear_tool_uses_20250919"}]},
)
```

The memory tool goes in `tools` with the type `memory_20250818` and the name `memory`, and the clearing strategy goes in the `edits` array of `context_management`.

Two separate prompts push Claude to write things down. The first comes from the memory tool itself, which tells Claude to save its progress while it works. The second comes from the API, which warns Claude to store important information when the context gets close to the clearing threshold. That second prompt depends on the model: with Claude Opus 5.6 and Claude Sonnet 5.6 the API sends no such warning. The request above uses Claude Opus 5.6, so a developer running it should test whether Claude saves what it needs before clearing happens.